SEP-2164, created on 2026-01-28 for the Model Context Protocol (MCP), includes a rule for clients in its migration path. During the transition, MCP clients SHOULD handle two JSON-RPC error codes as meaning resource not found: `-32602`, the newly standardized Invalid Params code, and `-32002`, the code the specification had recommended before. The rule is stated at SHOULD strength and is tied to the transition period, alongside a separate step asking SDKs to move to `-32602`.